**Letting a team lead report on one part of a Claude Enterprise organization**

A department head who needs usage analysis for their own team doesn't have to become an admin. On Claude Enterprise plans, that person can be made a delegate with scoped access to smart reports, which lets them create and view reports only for their assigned groups, departments, or cost centers. The same create and view abilities belong to Primary Owners, Owners, Admins, and custom roles with analytics view access. All of this depends on smart reports being enabled for the organization first, since the feature starts turned off.